# Build or reuse: parsing the Access Transparency log

**Question.** We want cryptographic evidence that no Access Transparency event was removed or altered after Anthropic committed it. The Compliance API on Claude Platform supplies signed checkpoints and Merkle proofs from our organization's transparency log for that purpose. Do we need a custom parser?

**Case for reuse.** The log follows C2SP tlog-tiles (https://c2sp.org/tlog-tiles), an open specification. Under it, a log is published as signed checkpoints alongside static, cacheable tiles that hold hashes and entries. A client downloads the hashes and can work out every proof locally. Tooling written for that standard can parse this log's checkpoints, tiles and proofs, so the format layer does not have to be ours.

**What the tooling must extract.** A checkpoint is a short text document, published whenever the log grows. It states the origin that identifies the log, the present size, and the root hash committing to every leaf (entry). It may bear a signature from more than one signing key, so a design that assumes exactly one is too narrow.

**What the tooling must accept.** It needs a set of keys rather than a single key. The public keys come from the verifier keys endpoint. Ahead of a planned rotation Anthropic lists the incoming key before using it and leaves earlier keys in place, which lets archived checkpoints go on verifying.

**Risks either way.** The feature is in beta, and endpoints and response shapes can change, so we should isolate the fetching code. The log is also informational. It is not designed or certified to satisfy any security, privacy or regulatory requirement, and whether it fits our obligations is ours to determine.

**Recommendation.** Reuse tlog-tiles tooling for parsing.